A financial analyst is cleaning a large Google Sheet with Claude and has clicked "Allow" a dozen times for routine fixes. He trusts the work and wants fewer interruptions.

Claude for Google Workspace (in beta for Pro, Max, Ultra, Team, and Enterprise plans) has a mode selector at the bottom of its sidebar, with two settings.

**Ask before edits** is the default and the one he is in. Claude shows what it is about to do, in plain language, and waits for him to click "Allow."

**Accept all edits** lets Claude make ordinary content edits without stopping, which suits his cleanup. It does not remove every prompt: Claude still pauses for approval on anything that touches links, external images, web addresses, or someone's access to the file.